Stacking several middleware on one Anthropic SDK client is done at creation time, in one of three styles. Chained calls appear in Java, as `.addInterceptor(first).addInterceptor(second)`, and in Rust, as `.middleware(first).middleware(second)`. Go passes separate arguments to `option.WithMiddleware(first, second)`. The other languages supply a list: PHP uses `'middleware' => [$first, $second]`, C# uses `Handlers = [first, second]`, TypeScript and Ruby use `middleware: [first, second]`, and Python uses `middleware=[first, second]`.